**`multiagent_20261001` in the `/claude-api` skill**

`multiagent_20261001` is what the `/claude-api` skill in Claude Code builds Managed Agents subagent teams on, starting with version 2.1.309. Dynamic workflows are on by default in the teams it builds. Before this change, the skill used `coordinator` for these subagent teams.